**When tool definitions crowd the context window**

An agent with a large set of tools spends context on the tool definitions themselves, separately from any output the tools return. Features aimed at results address another problem: tool-result clearing removes old output from the window, and programmatic tool calling stops big output from arriving there. For Claude agents whose bloat comes from having many tools defined, the feature that cuts it down is tool search.